`MultipartField.<InputStream>builder()` in the Anthropic Java SDK builds a file field whose content comes from an `InputStream`, which can be a stream opened on a URL. The example sets `value` to the stream, `filename` to `document.pdf` and `contentType` to `application/pdf`. `FileUploadParams.builder().file(...)` receives the field, and `client.files().upload(params)` performs the upload.

```java
FileUploadParams params = FileUploadParams.builder()
    .file(
        MultipartField.<InputStream>builder()
            .value(URI.create("https://example.com/path/to/file").toURL().openStream())
            .filename("document.pdf")
            .contentType("application/pdf")
            .build()
    )
    .build();

FileMetadata fileMetadata = client.files().upload(params);
```